The list of models that take a thinking token budget is one entry longer on the Claude API than on Claude Platform on AWS, Amazon Bedrock (bedrock-runtime), Google Cloud or Anthropic-hosted Microsoft Foundry. Plain Amazon Bedrock and Azure-hosted Foundry lack that entry as well. The extra model is Claude Mythos Preview, whose status for extended thinking (the legacy Messages API setting built on `budget_tokens`) is available on the Claude API and unlisted on every other platform.